Hamid built a server for a travel startup, and he keeps emailing usage tips to the teams that connect to it so they can paste them in for their language models. He would prefer the advice to travel with the server.

The Model Context Protocol (MCP) specification version 2026-07-28 has a place for it. The `DiscoverResult`, which a server returns for a `server/discover` request, can contain an `instructions` field: guidance in ordinary language, aimed at LLMs, on using that server well. A short example value:

```json
{
  "instructions": "This server provides weather and resource utilities."
}
```

Hamid writes his tips as a string in that field. `instructions` is optional, so a server may omit it. Calling `server/discover` is also optional for clients, which means a client that skips discovery never gets that response.